A call such as `await client.Messages.Create(parameters)` can return without an exception even though part of the response has an unexpected type. That is the default behavior of the Anthropic C# SDK for the rare case in which the Claude API returns data that differs from the expected type: there is no upfront failure. The error is deferred until the program directly reads the affected property, and what it throws at that moment is `AnthropicInvalidDataException`.